**`anthropic-beta: analytics-usage-cost-2026-08-24` in a Claude Enterprise migration**

This beta header is the only new header required when a Claude Enterprise organization moves from the legacy usage and cost reports (such as `usage_report` and `cost_report`) to the Usage and Cost Analytics API. The key, earliest date, 456-day lookback and 31-day span carry over. So do the user `actor` fields, the metric and amount fields, `data_refreshed_at`, the cursor rules and the organization-level rate limit. Filter and dimension names and values also stay, except `user_ids[]` and the Claude Tag product value.

```
anthropic-beta: analytics-usage-cost-2026-08-24
```